**Getting consistent workflows from structured input (MCP)**

A trip request can be typed as loose prose, or it can be captured as defined values: New York to Barcelona, June 15-22, a $3000 budget, 2 travelers, and interests in beaches, architecture and food. The second approach begins with the user choosing a template, here "Plan a vacation", and ends with workflow execution that is consistent because it follows that template. In the Model Context Protocol (MCP), the server feature that makes this possible is the prompt system.